**A lookup table with no match**

A biotech lab's notebook joins its Claude spending to a table of friendly model names. Some rows fall out of the join, so the yearly total shrinks. The dropped rows show either an empty model or the label `no-model`.

These rows are expected. When a Claude Enterprise Analytics API cost or usage report is grouped by `model`, usage or cost that is not attributed to any model has `model: null`. Code execution and some flat fees are examples. Such rows can also have `context_window: null`. Before November 1, 2026 (UTC), some of them have `model: "no-model"` instead, and the two values should be treated the same.

Mapping both to one label before the join keeps the rows. In Python:

```python
def model_label(model):
    if model is None or model == "no-model":
        return "unattributed"
    return model
```